**Wanting more control over a second model in Claude Code**

If you need more say over when a stronger model gets involved, or a different configuration for it, look at subagents or `opusplan` in Claude Code. You can invoke a subagent yourself, and `opusplan` starts when you enter plan mode. The reason to consider them is that the remaining option for a mid-task second opinion leaves timing to Claude and sends the whole conversation to the second model on every call. That option is the advisor tool, which is deprecated.